**Worked example: deciding whether tool search pays on the Claude API**

A team connects a Claude API agent to several MCP servers and wants to know whether to adopt tool search. With tool search, rarely-used tools are marked with `defer_loading`, and their definitions load only when needed.

**Clearing the duplicate first.** The system prompt holds several paragraphs that describe each tool in prose. The team deletes them, because the tool schemas are rendered into the request anyway and the recap did nothing except inflate the prefix.

**Checking the threshold.** Tool search starts to pay when schemas run past roughly 10K tokens; with less than that, the search step is overhead. MCP servers get to that size fast, and the team finds that its schemas are beyond it, so a trial is justified.

**Measuring the new request.** The first attempt, through the token-counting endpoint, fails: that endpoint rejects server tools, and the request now includes tool search. The workaround is to send the real request with output capped at one token and read the billed input from the usage figures in the response.

```
max_tokens: 1
```

The four usage meters are `input_tokens`, `cache_creation_input_tokens`, `cache_read_input_tokens` and `output_tokens`. This probe is an actual model call, so it is billed, though the call is tiny.

**Judging the result.** The probe shows a smaller input, which settles only the size of the first request. Deferring context can lead the model to spend discovery turns fetching what it previously read inline, so the whole task may cost the same or more. The team runs its eval with and without `defer_loading`, compares cost per completed task together with accuracy, and keeps tool search only if those numbers hold up.